Years ago a volunteer wrote a script that turns a running club's race results into newsletter paragraphs. It imports two constants that mark who is speaking, wraps the text in them, and sends one long string to Claude. A new maintainer installs the `anthropic` Python SDK 1.x and the script stops working.

The script depends on `completions.create`, `HUMAN_PROMPT` and `AI_PROMPT`. Version 1.x removed long-deprecated surface, and code using any of these three names breaks. The fix is to port each such call to the Messages API. A quick search finds what needs porting:

```bash
grep -rnE "completions\.create|HUMAN_PROMPT|AI_PROMPT" .
```

The port is not purely mechanical, because a model has to be chosen for the ported calls. That choice belongs to whoever owns the project, so the maintainer should state the selected model plainly in the upgrade notes and not bury it in the diff.